Incognito chat in Claude does not support Cowork, the feature in which Claude works through the steps of a task that the user describes. On accounts with the legacy setup, where the message box normally shows **Chat** and **Cowork** as separate options, both options are hidden while incognito is on. Turning incognito off brings them back, and the user can then select **Cowork** and describe the outcome they want.